"If I remove this block, does the host open up?" asks Adaeze, who manages Slack tooling at an architecture firm and is clearing out old network rules for Claude.

The deletion alone does not settle it. In the beta Claude Tag API, each rule she is looking at is a Bundle Domain, an entry by which a Bundle (a set of access granted to Claude) allows or blocks requests to hosts. She removes one with Delete Bundle Domain:

```
DELETE /v1/organizations/claude_tag/bundles/{bundle_id}/domains/{domain_id}
```

After the deletion, the requests that the entry allowed or blocked are decided by what else covers them. Removing a block therefore does not by itself mean that the requests go through, and removing an allowance does not by itself mean that they stop. Before deleting, Adaeze can review the Bundle's other entries with GET `/v1/organizations/claude_tag/bundles/{bundle_id}/domains`.